Reading through interviews about a language-learning app, Lucía notices that commuters practising for ten minutes and students cramming for exams seem to want opposite things. Her marketing colleague asks for a description of each group and how large it is.

The synthesize-research skill, part of the product-management plugin in Anthropic's anthropics/knowledge-work-plugins repository, includes a part called User Segments / Personas when the research reveals distinct user segments. Each segment is described by four items: its name and description, its key characteristics and behaviors, its unique needs and pain points, and a size estimate if data is available.

The last item carries a condition that matters for the colleague's request. The skill calls for a size estimate only where data supports one, so Lucía gets figures for commuters and students if her inputs contain that data.